Server-side fallback still rejects invalid values on supported fields. In this Claude API beta, putting `speed: "fast"` on a `fallbacks` entry whose model has no fast mode returns a 400 error. The same setting inherited from the request is handled gently: under both `server-side-fallback-2026-07-01` and `server-side-fallback-2026-06-01`, the attempt runs at standard speed. Of the settings that an attempt resolved to, the response reports only `usage.speed`.